**Q: Python example for showing Claude the elapsed time in a tool-use loop?**

Append the time to the newest user message before each Claude API request. If the message's last content block is a `tool_result`, the clock goes at the end of that block's content. Otherwise it becomes a new text block. `TIME_LIMIT` is your limit in seconds, such as 60, and `history` is the conversation's message list.

```python
def add_clock(message, seconds):
    clock, last = f"elapsed {seconds:.0f}s / {TIME_LIMIT}s", message["content"][-1]
    if last["type"] == "tool_result":
        last["content"] += f"\n\n{clock}"
    else:
        message["content"].append({"type": "text", "text": clock})

task_start = time.perf_counter()
while True:
    add_clock(history[-1], time.perf_counter() - task_start)  # the newest message only
    ...
```

Leave earlier clocks untouched so the cached prefix still matches, and keep a timeout in code in case the model doesn't respect the clock.